Connectors from claude.ai load in Claude Code under one condition: your claude.ai subscription must be the active authentication method. MCP servers as a whole work on every Claude Code provider, and this condition is one of their provider-specific differences. A session authenticated with an Anthropic API key or through a cloud provider such as Amazon Bedrock does not load claude.ai connectors.